**Is the setup token for a Claude Enterprise MCP tunnel spent once the installer has used it? I assumed it became harmless.**

It stays live. Until the token expires or is revoked, anyone holding it can add a certificate authority (CA) to the tunnel or revoke one, whether or not your install has finished. With the **Setup token** certificate option, the stack's setup component uses the token to add its CA through the tunnel certificate API, which is in beta. A running install has no further use for it, so revoke it as soon as setup passes. An Owner does that in claude.ai, under **Setup tokens** on the tunnel's page.